`option.WithMiddleware` is how the Claude Go SDK attaches the client-side refusal fallback from `lib/betafallback`, which lets another model take a request refused by Claude Fable 5.2 (`claude-fable-5-2`) on platforms where server-side fallback is not documented. Position matters when a `bedrock.With...` or `vertex.With...` option is present: the middleware comes first in `anthropic.NewClient`.

```go
client := anthropic.NewClient(
    option.WithMiddleware(betafallback.BetaRefusalFallbackMiddleware(...)),
    // the bedrock.With... or vertex.With... option follows here
)
```

Listed after the platform option, or passed on a single call, the middleware silently does nothing.